Prompt caching of a large shared system prompt in the Claude API is expressed in the JSON body of a cURL request. The `system` value is an array of text blocks, and `cache_control` sits inside the block, next to `type` and `text`. The user's question stays in `messages`.

```bash
curl https://api.anthropic.com/v1/messages \
  -H "Content-Type: application/json" \
  -H "x-api-key: $ANTHROPIC_API_KEY" \
  -H "anthropic-version: 2026-10-21" \
  -d '{
    "model": "claude-opus-5-6",
    "max_tokens": 16000,
    "system": [
      {"type": "text", "text": "<large shared prompt...>", "cache_control": {"type": "ephemeral"}}
    ],
    "messages": [{"role": "user", "content": "Summarize the key points"}]
  }'
```